**Q: I see several "demand" commands in Claude for Legal's litigation plugin. Which one does what?**

The `litigation-legal` plugin in Anthropic's Claude for Legal has three demand-letter agents. Demand Intake gathers context before drafting: parties, facts, basis, leverage and privilege. Demand Letter Drafter drafts a demand with FRE 408 (Federal Rule of Evidence 408) awareness and a send gate. Demand Received Triage handles the other direction, triaging an inbound demand with options, a portfolio cross-check and a handoff.

```
/litigation-legal:demand-intake
/litigation-legal:demand-draft
/litigation-legal:demand-received
```

The commands appear in the same order as the agents above. The first two serve a demand you are preparing, and the third serves one you received. All three produce drafts for attorney review.